**Q: How is a user represented in Claude's organization Analytics API? Fields, please.**

The Claude platform's beta organization Analytics API uses the `BetaAnalyticsUser` object, which represents a user in the organization, identified by tagged id and email address. It has three fields:

```
type: "user"
id: string
email_address: string
```

The `type` field is the object type and is always `user`, which is also its default. The `id` field is a tagged user identifier, such as `user_...`. The `email_address` field holds the email address of the user. Per-user activity data for a given day is described by a different object, `BetaAnalyticsUserActivity`.